**Do `invalid_scope` and `invalid_grant` both force a re-login when a Claude sign-in refresh fails? I lump them into one handler.**

Split them, because only one calls for a new sign-in. For signing in with Claude, which is in beta:

- **`invalid_scope` on a refresh:** The refresh asked for a scope that the person didn't approve, for example `profile` when they approved only `openid`, `email`, and `offline_access`. Correct the request by sending only approved scopes, or leave out `scope`. Omitting it returns every approved scope that's still on for your app.
- **`invalid_grant` on a refresh:** The refresh token has expired or is no longer valid. Sign the person in again.

The first error points at the request that your code built, and the second points at the token that it sent.